The Telemetry & updates category of Claude Desktop on 3P's managed configuration includes these keys, each of which also works with the Admin Console. `rateChatsEnabled` is shown as "Rate chats", `otlpContentCapture` as "Content capture", `otlpTracesEnabled` as "Export traces" and `otlpAttrMaxChars` as "Telemetry attribute length limit". `relaunchEnforcementHours` carries the label "Configuration relaunch window", `configRecheckIntervalMinutes` is "Configuration re-check interval", and `disableLocalConfigCache` is "Keep only your organization ID and restrictions on disk".